Before approving a redesign, an engineering lead named Sunita wants to know whether adding a sorting step in front of her team's Claude API helpdesk assistant is worth an extra call on every request.

The proposal is a routing workflow: an initial Claude call categorizes the request, and one specialized pipeline handles it. The pattern works well when:

- the application handles diverse types of requests that need different approaches
- categories that cover the use cases can be clearly defined
- Claude can handle the categorization step reliably
- the performance benefit of specialized processing outweighs the overhead of the routing step

Sunita turns these into questions for her team. Their password, hardware and software tickets do need different handling and sort into clear groups. She asks for a trial of the categorization prompt and a comparison of answer quality against the added overhead before deciding.